**Two kinds of compaction, both beta, for Claude on Google Cloud**

Compaction comes in two forms for requests made through a Google Cloud project: threshold compaction and on-demand compaction, the latter accompanied by a tool runner compaction helper. All three are beta. So are context editing, Resumable Messages, message threads, turn-scoped system messages and mid-conversation tool changes. Among these conversation controls, the one with no beta mark is mid-conversation system messages. That is the lineup on Claude Models on Google Cloud (Anthropic managed), where Anthropic runs the Claude API and Google Cloud handles access and billing. Supported models are given on the individual feature pages.